CREparser Deal Review does more than read rent rolls, T12 operating statements, offering memoranda, loan agreements and leases. Its Claude marketplace listing says it also checks three other commercial real estate documents against the leases they rely on: estoppel certificates, CAM (common area maintenance) reconciliations and tenant ledgers. In each of these checks, the lease is the document used for comparison.